Priya maintains a payments backend and picks the smaller model in Claude Code to save time. Each reply arrives quickly, but she spends her afternoons correcting direction and repeating instructions, so the tasks do not finish any sooner.

The Claude Code team at Anthropic recommends the opposite habit: use Opus with thinking for everything. The team grants that Opus is bigger and slower than Sonnet. Its reasoning is that you have to steer Opus less and that Opus is better at tool use, so it is almost always faster in the end than a smaller model. The claim is "almost always," not "always," and it concerns total time to a finished result, not the speed of a single reply. For Priya, that means running her Claude Code sessions on Opus with thinking and judging speed by when the work is done.